**Walkthrough: adding `acme/billing` to a Bundle, three possible refusals**

Suppose a Bundle lists the repository `acme/web`, and you send a list holding `acme/web` and `acme/billing` through the Claude Tag API (beta, Claude Enterprise organizations only).

First work out what you added. An entry counts as added when it isn't in the same list in a current read, so `acme/billing` is added and `acme/web` isn't. Repository errors, all of which have status `400`, come from requests with such an entry.

Now look at `error.details.error_code`.

**`repository_not_available`.** An added entry names nothing that Claude's GitHub App reaches in a GitHub organization connected in claude.ai. The offending entries appear in `error.details.repositories`. Compare each one with the connection in claude.ai and with the App's installation.

**`cmek_operation_unsupported`.** This `400` has nothing to do with `acme/billing` itself. Your organization uses customer-managed encryption keys (CMEK), so it can't add repositories or plugins through this API. Adding or updating credentials or domain entries is blocked as well.

**`cmek_not_ruled_out`.** Also a `400`, this one covers more situations: the organization uses CMEK, is approved for it, or has a setup in which Anthropic can't rule it out. The message says that the organization "may use customer-managed encryption keys". The refused changes match the previous code exactly.

Only the first refusal points you to GitHub. For either CMEK code, ask your Anthropic account team what your organization can change.